A data engineer runs her old-versus-new comparison for the first time after porting a parsing library, and nearly every case comes back as a mismatch. She is about to send agents to rewrite the port.

The Claude Code Migration Kit advises debugging the referee, the check that compares the two versions, before believing its verdicts. In the words of its README, "A referee that fails everything is usually broken, not right."

The advice comes from early testing. In one run, all reported divergences were false. They traced to two comparator bugs, one in whitespace handling and one in which JSON.stringify converted NaN/-Infinity to null, and none traced to the port. Her first task is to inspect the comparison code.